**Surely step-up scopes apply just to the agent and MCP server that need them? Asking about workload authorization grants on self-hosted Claude Managed Agents.**

Their reach is much wider. The field `allowed_step_up_scopes` belongs to an entry of `agent_identity.wag.authorization_servers`. It lists the values beyond the credential's scope that an MCP server can ask for by returning an `insufficient_scope` error.

If the authorization server allows it, any MCP server under that entry can add those values to any agent's token, and no person approves the change. Before listing a value, look at every MCP server that the entry's `urls` prefixes cover and decide whether each should have that ability. The field has no default.